**Our production calls to Claude carry a couple of beta headers. Do I need to pass the thinking-binding one to `drop_block_probe.py` myself, and what about the others?**

You don't need to supply the binding beta. The probe, a script that tests whether thinking blocks survive the preserved-thinking prefix check on models such as Claude Fable 5.2, sends `thinking-binding-controls-2026-08-01` on every request. Any other beta that your production requests carry is added with `--beta <value>`:

```text
python3 shared/preserved-thinking-migration/drop_block_probe.py --self-test --model <the target model id> --yes --beta <value>
```

For the self-test on the Claude API, the bare command without `--beta` is enough.